**How widely used is Postman, actually? I keep seeing it mentioned as a Claude customer.**

Anthropic's customer case study on Postman puts its user base at more than 40 million developers and 500,000 organizations, a group that includes 98% of the Fortune 500. Those users rely on Postman to build, test, and manage APIs (application programming interfaces, the endpoints through which software systems talk to each other). The case study classifies Postman as a medium-sized software company located in North America. Postman builds on the Claude Platform, the API through which companies use Claude models in their own products, and AWS is listed as its partner.